**Questions and answers: two ways to fall back from Claude Fable 5, and what each returns**

*Where can the server do the retry?*
On the native Claude API and Claude Platform on AWS, through the `fallbacks` parameter and the beta `server-side-fallback-2026-06-01`. Amazon Bedrock, Vertex AI, Microsoft Foundry and the Message Batches API do not currently support it.

*What is the alternative?*
The Python, TypeScript, Go, Java and C# Anthropic SDKs include a refusal-fallback middleware. In Python the imports are `from anthropic import Anthropic, BetaFallbackState, BetaRefusalFallbackMiddleware`. You give a client its list of fallback models, such as Claude Opus 4.8, one time, supply a `BetaFallbackState`, and keep calling `client.beta.messages` normally.

*With server-side fallback, what happens to text already streamed when a classifier blocks?*
All of it stays. `stream.get_final_message()` returns three parts in order: what Fable 5 had produced, a `{"type": "fallback"}` content block marking the switch, and the text with which the fallback model carried on.

*How can I tell that no model answered?*
Check `stop_reason` in both setups. With server-side fallback, a final value of `"refusal"` signals that the entire chain declined. The middleware works through its list one model at a time, and when the last entry also refuses it hands back the original refusal without raising an error.

*Which model gets the next turn under the middleware?*
The one that accepted. Its name is recorded in `BetaFallbackState`, and follow-up turns that reuse the state remain on it. The middleware also looks after the fallback content blocks in the conversation history.